`find_learning_components_from_standard` is the second Learning Commons Knowledge Graph call in the English Language Arts sequence of `k12-lesson-plan-creation`, a skill in Anthropic's k12-teacher-skills repository. It takes the `caseIdentifierUUID` stored from the resolved standard:

```
find_learning_components_from_standard(caseIdentifierUUID)
```

The skill has Claude extract up to 5 sub-skill descriptions, if any are available, use them directly as SWBAT ("students will be able to") bullets in Section 2 of the lesson plan, and discard the rest.